Servers that were scaled to zero for an upgrade of self-hosted Claude Managed Agents on Kubernetes may stay stopped after you run the usual server chart upgrade. This is the behavior when the deployment uses autoscaling: the ordinary `helm upgrade` leaves stopped servers as they are, and starting them takes the two steps meant for autoscaled servers. Access to the upgraded server can need attention too. An operator who connects through a forwarded port has to restart `kubectl port-forward` after the upgrade.